**Q: I changed domain entry A so it would be identical to entry B and got `domain_already_exists`. I figure the API merged them and A is gone now, right?**

No merge happened. The Claude Tag API (beta, Claude Enterprise organizations only) refused the update, so entry A is still in the Bundle and still allows or blocks exactly what it did before your request.

The `409` tells you that the Bundle already has an entry with the `match` and `action` that you sent, and `error.details.domain_id` holds that entry's ID, which is B in your case. If B replaces A, delete A, the entry that you tried to update. Until you do, A's old rule stays in effect alongside B.